A session update that fails with `400` on a self-hosted Claude Managed Agents server may be touching a metadata key that is fixed at creation. Adding such a key later is rejected, and so is editing or deleting it, so its value belongs in the request that creates the session. The keys affected are those that your server forwards to obtain short-lived gateway tokens.